**`openURL` in Zoom Virtual Agent iOS integrations**

`openURL` is a command that the `virtual-agent/ios` skill of the partner-built Zoom plugin describes as deprecated. The skill does not call for removing support for it, but it limits that support to a fallback role. The rule appears among the skill's hard guardrails for Zoom Virtual Agent on iOS:

```
- Keep deprecated `openURL` command support as fallback only.
```

The Zoom plugin is part of Anthropic's knowledge-work-plugins repository.